**Splitting the Claude bill by client**

Omar handles finance at a consultancy. Every month he divides the company's Claude spending among client engagements by asking team leads for estimates and typing them into a spreadsheet. Each engagement has its own Projects in claude.ai.

The usage and cost reports can do this split, and Anthropic's `ant` command-line tool gained the needed support in two releases. Version 2.19.0 (2026-12-10) added filtering and grouping by claude.ai Project, and filtering and grouping by Project tag. The same version added support for Project tags in the Admin API. Version 2.20.0 (2026-12-14) added chat and session tags to the usage and cost reports.

With 2.19.0 or later, Omar can group a cost report by Project, or by Project tag when one client spans several Projects. If he also wants chat and session tags in the reports, he needs 2.20.0 or later.